An operations lead at a regional delivery firm has numbers scattered across several places. Shipment history sits in Snowflake, a forecasting group works in Databricks, and one depot still sends its weekly totals as a spreadsheet export. Before installing a tool for asking questions in everyday language, she wants to know which of these it can read.

Analytics Agent, a plugin in the Claude marketplace, works with Snowflake and Databricks, and with other data warehouses and databases. The condition is that the user's AI tool must be able to query them, so a database that her tool cannot reach falls outside what the plugin covers. Analytics Agent also works with CSV files, which hold comma-separated rows of text, and with SQLite database files. The depot's export qualifies if it is saved as CSV.